**Q: I'm new to the corporate secretary job. Why does Anthropic's board-minutes skill care so much about format? Aren't minutes basically notes?**

The board-minutes skill, part of the corporate-legal plugin in Anthropic's claude-for-legal repository, does not treat them as notes. It states that "Board minutes are a legal record." On that view they need to be accurate, complete, and in a format that will hold up under scrutiny. The skill gives three examples of such scrutiny: a financing due diligence review, a regulatory inquiry, and an M&A data room. Its stated aim in drafting minutes in your house format is that you spend your time reviewing and correcting the draft rather than formatting and re-typing.